A new administrator at a game studio asks how much of @Claude's setup he can package together for the build team. @Claude is the agent that answers when tagged in a connected chat surface, and the package he has in mind is called an identity profile, a named and reusable bundle of policy.

The `config-guide` skill of the claude-tag-troubleshoot plugin lists five things that a profile can hold:

1. Network rules, which are ordered allow/deny entries for outbound traffic.
2. Credentials, which are secrets such as API keys and OAuth tokens, made available to the session's tools.
3. GitHub repository permissions, which give read and optionally write access to specific repositories.
4. Plugins, which load in every session the profile applies to.
5. An instructions addendum, which is optional free text appended to the system prompt.

He can define these together once and reuse the bundle in many places.